**Q: What were the hard parts of rolling out Claude across Syracuse University?**

Anthropic's case study describes two challenges. On the adoption side, Syracuse had to convince faculty that AI belonged in the classroom. On the data side, it had to prepare decades of institutional information so that Claude could work with it.

The teaching problem was laid out by Jeff Rubin, Syracuse's Senior Vice President and Chief Digital Officer, who had taught at the university for 30 years. The lecture model has stood largely unchanged for over a century, and Rubin said that with 200 students or 15, "the problem is always reaching every student, where they are." He added: "Some students believe the content is moving too fast, some too slow. You can't individualize it."